A technical writer keeps an internal onboarding guide for colleagues who build Model Context Protocol (MCP) servers. One line tells new hires that a tool's structured result is always an object, and a developer has just called that line outdated.

The developer can point to SEP-2106, an MCP proposal created on 2026-01-06 and now Final. It called for three edits to the MCP tools specification. The statement that `structuredContent` (a tool result's structured data) is "returned as a JSON object" was to be removed. The text was to clarify that the field can be any JSON value conforming to the tool's `outputSchema`. Examples of array responses were to be added.

The writer can revise the guide the same way, adding that servers returning arrays or primitives MUST also send the serialized JSON in a `TextContent` block for older clients. She should take final wording from the current specification, since the SEP is a historical record.